**Failed** is the result that skill and plugin security scanning on the Claude Enterprise plan gives a skill that doesn't get through the check for misuse. The member sees the skill marked **Blocked**, along with a banner that states the reason if the scan recorded one. The skill can't be used unless someone allows that version past the scan.